Lena looked up which team areas a reporting bot belongs to and now wants to edit one of those memberships. The object she used for the lookup offers no method for editing, so she is about to remove the bot and add it again.

A direct call exists on the other side. The Anthropic Python SDK exposes service account workspace membership in beta from two directions, with `BetaServiceAccountWorkspaceMember` as the shared type. `client.beta.organization.service_accounts.workspaces` starts from a service account and has `list`, `add` and `remove`. `client.beta.organization.workspaces.service_accounts` starts from a workspace and has `retrieve`, `update`, `list`, `add` and `remove`. Only the workspace side has `retrieve` and `update`, so Lena switches to it:

```python
client.beta.organization.workspaces.service_accounts.update(
    service_account_id, workspace_id=workspace_id, **params  # params: request fields
)
```